**Turns and threads in Claude Managed Agents tracing**

Two units organize the OpenTelemetry spans of a Managed Agents session. A *turn* is one agent turn, recorded as an `anthropic.session.turn` span. A *thread* is identified by a session thread ID, and a session with multiagent orchestration on can have several threads.

Turns get their place in the trace from whatever starts them. Each Sessions API request has a span, and a turn that a request starts becomes a child of that request's server span. After `sessions.events.send` delivers a user message, its server span can end while the turn beneath it keeps running.

A turn on another thread can appear within a turn that is in progress. One example trace has this nesting:

```text
anthropic.sessions.events.send (SERVER)
  anthropic.session.turn
    anthropic.model_request
    anthropic.tool_use bash
    anthropic.session.turn (another thread)
      anthropic.model_request
    anthropic.model_request
```

The inner turn has its own model request, and the outer turn makes one more model request afterwards.

Since indentation places two threads in one subtree, IDs are the way to separate them. Grouping by `gen_ai.conversation.id`, which holds the session thread ID, isolates a single thread, and sorting that group by start time turns it into a transcript. Grouping by `anthropic.session.id` brings all the threads of the session together, across traces.

The Full content mode, which adds prompts and responses to spans, shows what passed between threads. Messages from other threads are part of a turn span's `gen_ai.input.messages`, alongside your messages and tool results and `system.message` events. The turn's `gen_ai.output.messages` records the agent's messages, tool uses, and tool results. Under Metadata only, the default mode, spans do not include prompts and responses.